Olga, a senior engineer at an energy utility, worries that an assistant delegating exploration to helper agents will work only from their reports and never look at the code itself. The `/feature-dev` command in the Feature Development Plugin (anthropics/claude-plugins-official) handles this in Phase 2, Codebase Exploration.

In that phase Claude launches code-explorer agents, which trace through the existing code, and each agent is to include a list of 5-10 key files to read. Once the agents return, the command tells Claude to read all of the files they identified, with the stated purpose of building deep understanding. After that reading, Claude presents a comprehensive summary of the findings and the patterns discovered, which Olga can check against what she knows of the project.